Lucía is designing a database table to mirror what her architecture firm's agent has saved, and she needs to know which columns to create.

The memory object returned by List Memories, a beta Claude API endpoint, gives her the list. A memory (`BetaManagedAgentsMemory`, with `type: "memory"`) is a text document at a path inside a memory store. It has `id`, `path`, `content`, `content_sha256`, `content_size_bytes`, `memory_store_id`, `memory_version_id`, `created_at` and `updated_at`:

```json
{
  "id": "mem_011CZkZ9X2dpNyB6YbtxvB6e",
  "content_sha256": "ba7936d94c84d948a2232088f78228f175df6a8353b2d5bc9228eee5794a0024",
  "content_size_bytes": 28,
  "created_at": "2026-03-15T10:00:00Z",
  "memory_store_id": "memstore_01Wf3kQ8tZxB2mVr7HcJ4aNd",
  "memory_version_id": "memver_011CZkZBJq5dWxk9fVLNcPht",
  "path": "/preferences/formatting.md",
  "type": "memory",
  "updated_at": "2026-03-15T10:00:00Z",
  "content": null
}
```

She makes the `content` column nullable, because the default `view=basic` returns it as `null`. For the key she picks `id`, which survives a change of path.